A banker preparing a sell-side mandate, assembling a buyer universe or evaluating potential partners needs to know who might acquire a company and whom to approach first. That work involves finding strategic buyers and financial buyers, judging their fit, and ordering the outreach. In the anthropics/financial-services repository that Anthropic publishes on GitHub, the Investment Banking plugin handles this job through a skill called buyer-list, which organizes potential acquirers for sell-side M&A processes.